Asking a Claude Managed Agents session to review an auth module, and seeing everything that follows, takes two steps in a fixed order. Open the event stream, since anything occurring earlier is not delivered on it. Then send the request, wrapped in a `text` block inside the `content` list of a `user.message` event. With the Python SDK:

```python
with client.beta.sessions.events.stream(
    session_id=session.id,
) as stream:
    client.beta.sessions.events.send(
        session_id=session.id,
        events=[{"type": "user.message", "content": [{"type": "text", "text": "Review the auth module"}]}],
    )
    for event in stream:
        ...  # process events
```